**I'm converting my chat-style Claude Managed Agents app to a scheduled deployment. Which runtime code stays, and what replaces it?**

The session loop goes, because a scheduled deployment has no per-run kickoff for your code to send. Three pieces replace it:

1. A manual trigger, `POST /v1/deployments/{id}/run`, which tests the job immediately instead of at the first firing and doubles as the smoke test.
2. A fetch helper that takes the latest `deployment_runs` entry, reads its `session_id`, and uses it for the Console URL and for `files.list(scope_id=session_id)` to get the artifacts.
3. Handling for paused tool calls. Nobody streams a scheduled session, so a call with `evaluated_permission: ask` waits indefinitely until something answers with `user.tool_confirmation`.